**The legal team's tool in the Silvern Capital demo**

In Anthropic's February 24, 2026 Cowork demo, built around the fictional company Silvern Capital, most teams used Cowork but the legal team used something else. Their tool was an agent purpose-built for legal work, which Anthropic described as "reimagined from the ground up using the Claude Agent SDK." Its name is Thomson Reuters CoCounsel Legal.